A hobbyist following a Claude Cookbooks example can't tell why the API behaves the way it does, so she opens a GitHub issue asking for an explanation. Nothing in the notebook is broken; she is just confused.

The review-issue command in anthropics/claude-cookbooks, stored at `.claude/commands/review-issue.md`, treats this as a Question, its type for issues about usage, API behavior or clarification. Claude is told to provide a helpful, direct answer when possible and to link to relevant documentation at https://docs.claude.com. If a specific cookbook example applies, the draft references it. For ongoing discussion, the draft suggests Discord at https://anthropic.com/discord. One case goes elsewhere: if what she ran into is an API bug, the draft directs her to report it at the appropriate channel.